**`tools`, `skills` and `mcp_servers` in `agent_with_overrides`**

`tools`, `skills` and `mcp_servers` are optional arrays inside an `agent_with_overrides` object, which overrides a saved agent's configuration on `POST /v1/sessions` in the beta Managed Agents API of the Claude API. Each is a full replacement, not a merge: the provided array becomes the whole list. An empty array clears the list, and an omitted field preserves the agent's own list. This example clears the MCP servers and keeps the agent's tools and skills:

```json
{
  "type": "agent_with_overrides",
  "id": "AGENT_ID",
  "mcp_servers": []
}
```